UI5 TypeScript Conversion is a plugin listed in the Claude plugin marketplace, at claude.com/marketplace/plugins/ui5-typescript-conversion. Its listing describes it as a "SAPUI5 / OpenUI5 plugin for coding agents" and also as a SAPUI5 / OpenUI5 plugin for Claude. The plugin has one stated job: it takes UI5 projects that are written in JavaScript and converts them to TypeScript. Both SAPUI5 and OpenUI5 are named in the description of what the plugin covers.